The `session.status_idled` webhook is how an app resolves paused tool calls in a scheduled Claude Managed Agents session. Nobody streams such a session, so a call with `evaluated_permission: ask` would wait indefinitely. The handler, whose URL is registered in Console, lists the session's events and answers every paused call with `user.tool_confirmation`, denying it unless the user has given a rule. With async tools the webhook might not come, so the app should also list the events of `running` sessions on a timer and answer each call once.